Where does the agent's written reply appear when a Go program follows a Claude Managed Agents session? It comes in as content blocks on one kind of streamed event, so printing it takes an inner loop: range over `event.Content` and read `block.Text` from each entry. The event kind to match, in the Anthropic Go SDK's beta sessions API, is `anthropic.BetaManagedAgentsAgentMessageEvent`.

```go
for stream.Next() {
    current := stream.Current()
    switch event := current.AsAny().(type) {
    case anthropic.BetaManagedAgentsAgentMessageEvent:
        for _, block := range event.Content {
            fmt.Print(block.Text) // the agent's text
        }
    }
}
```